**All I did was widen what a Claude Tag Bundle credential matches. I never touched the secret. Why is the update refused?**

Widening the match is one of the updates that need the secret. The Claude Tag API (beta, Claude Enterprise organizations only) requires the secret in `auth` when an update lets the credential match more requests, and also when it changes another field of `auth`. Without it, you get status `400`, the code `credential_auth_required`, and this message:

```text
auth: must include the secret in an update that lets the credential match more requests or changes another field of auth
```

Send the update again with the secret included in `auth`. The C# and Go SDKs name that field `Auth`.